**Warning Claude after a tool has run in Claude Code**

To tell Claude about a problem spotted after a tool call, a `PostToolUse` or `PostToolUseFailure` hook should write the message to stderr and finish with exit code 2. The tool has executed by then, but Claude receives the text. Ending with exit 0 would hide it, because Claude Code shows Claude no stderr from such a run. For personal troubleshooting of exit-0 hooks on `PreToolUse` and similar events, debug logging exposes that stream.